Does a full cost review of a Claude API project skip the prompts? It does not: the claude-api skill's holistic pass, `cost-optimize`, includes an audit of them as a sub-lever within input-token hygiene. A developer who wants nothing beyond that audit, covering prompts, skills and tool descriptions and leaving caching, batching, effort and model aside, uses the narrower subcommand, `prompt-audit`.